`allowed_at` and `allowed_by_user_id` are optional fields on the Claude Compliance API activity `claude_plugin_security_scan_override_updated`, which covers allowing a plugin version despite its security scan and revoking that allowance. `allowed_at` is a date-time giving when the allowance was recorded; on a revocation it gives when the revoked allowance had been recorded. `allowed_by_user_id` is filled only on a revocation, where it names the administrator who had recorded the allowance. On an allow it is null, and the event's `actor` is the administrator who allowed the version.